**Postmortem: the retry loop that could not succeed**

*Summary.* A support assistant on Claude Sonnet 5.6, called through the Claude API, stopped answering in long conversations after a deploy that added a tool. Conversations already in progress were resent with their old thinking blocks and the new tool list.

*What the logs showed.* Each failure was a 400 of this form, where `N` and `M` locate the block:

```
messages.N.content.M: Invalid `signature` in `thinking` block. The block is bound to a different conversation. Remove the block, or set `thinking.block_binding.prefix_mismatch_behavior` to "drop_block".
```

Claude Sonnet 5.6 applies this history-editing check to every account. The message signals that something ahead of the block (system prompt, tool list or an earlier message) differs from when the block was produced.

*What made it worse.* Our wrapper resent failed requests unchanged, and an identical body never clears this error. Our pre-flight call to `count_tokens` failed too, since that endpoint can return the same 400.

*Mitigation.* The handler now deletes the thinking block named in the error plus all later ones, then retries a single time. When a history includes `role: "system"` messages, or two messages of the same role back to back, it deletes every thinking block instead.

*A flaw caught in the handler.* The first version matched only the words ``Invalid `signature` in `thinking` block``. That clause also opens a different error. When the sentence about being "bound to a different conversation" is missing, the signature was tampered with, and the result is a 400 whatever `prefix_mismatch_behavior` is set to. The handler now checks for the second sentence and logs the tampered-signature case separately.